**Recovering from `Refusing to apply edits: a hook is configured for file edits in this session`**

This Claude Code message blocks a one-step update, meaning a small change to an artifact's file included in the publish. What you do depends on what happens next:

- Claude edits the file and publishes it: no action is required.
- Claude halts at the message: ask it to edit the file and publish.
- The message recurs: quit Claude Code and relaunch it.
- The message returns even after the relaunch: turn off one-step updates.